Nadia, an IT manager at a regional logistics firm, has just been handed the company's Claude Enterprise rollout. She spent a morning clicking through one admin screen for every setting she needed and found only some of them.

Claude Enterprise is administered from three places. Organization settings hold most controls, such as roles, connectors and spend. The company's identity provider (IdP), for example Okta or Microsoft Entra ID, holds group definitions and membership. Claude Console holds API keys and developer access, as a separate organization with its own admin model.

A fourth place exists, Claude Code's managed settings, but it belongs to the organization's platform lead. Nadia should sort each task on her list into one of the three places and pass anything about Claude Code's managed settings to her platform lead.